# Worked Example: Planning a Three-Person Video View on Windows

A developer is planning a custom app on the Zoom Video SDK for Windows, a C++ library, that shows herself and two remote participants. She follows the `video-sdk/windows` skill from the partner-built Zoom plugin for Claude.

**Framework.** The skill offers three routes. Win32 native uses the SDK directly with the Canvas API and carries the label "best performance." WinForms (.NET) combines a C++/CLI wrapper with the Raw Data Pipe, while WPF (.NET) pairs a C++/CLI wrapper with BitmapSource conversion. She picks Win32.

**Layout.** Her candidates are the skill's four strategies: a grid (2x2, 3x3), a scrollable gallery view, a large active speaker plus thumbnails, and picture-in-picture. She settles on a 2x2 grid.

**Windows.** Because the skill requires one HWND (window handle) per user, three people need three windows or panels, each subscribed to one person's canvas. Her own window and the first remote one look like this, and the second remote user repeats the pattern:

```cpp
HWND selfVideoWindow = CreateWindow(...);
HWND user1Window = CreateWindow(...);

myself->GetVideoCanvas()->subscribeWithView(selfVideoWindow, ...);
user1->GetVideoCanvas()->subscribeWithView(user1Window, ...);
```

**Reading list.** From the skill's example guides she starts with JWT auth plus session join, then Canvas API video rendering. Should the app later show remote shares, the screen share subscription guide applies, since sharing differs from video. Other examples remain available for later features: raw YUV420 video capture, raw PCM audio capture, a virtual camera (sending raw video), a virtual mic (sending raw audio), cloud recording control, command channel messaging, and live transcription or captions.